**Reading an encoded image and its MIME type from a deployment**

When an image in a deployment's initial user message is supplied as Base64-encoded data, two values describe it: the encoded content and the format. The format is a MIME type, for example "image/webp", "image/gif", "image/jpeg" or "image/png", and it appears in the string `media_type`. The encoded content appears in the string `data`. Both are read-only, and both sit in the `base64` block of the image source that the beta Anthropic Terraform provider returns from its `anthropic_beta_deployments` data source:

```
items.initial_events.user_message.content.image.source.base64.data
items.initial_events.user_message.content.image.source.base64.media_type
```